**Fixing stale or wrong knowledge in Claude Tag**

Organizations change, and something Claude Tag wrote down earlier may no longer be true. When an entry is obsolete, have it dropped with `@Claude that's outdated, forget the entry about [topic]`. When an entry is mistaken, supply the right version with `@Claude remember for this channel: [corrected version]`. To find out which entries exist in the first place, ask `@Claude what do you remember about this channel?`. The entries these requests act on are Claude Tag's memory notes, which Claude goes on adding as it works and uses in later threads.